**Q: At what version did Claude Code become generally available, and did new models arrive with it?**

Version 1.0.0. Claude Code, Anthropic's agentic coding tool that runs in the terminal, became generally available with that release, and the same release introduced two models, Sonnet 4 and Opus 4. The changelog in the anthropics/claude-code GitHub repository gives 1.0.0 just two lines: "Claude Code is now generally available" and "Introducing Sonnet 4 and Opus 4 models". The entry listed immediately before it is 0.2.125, so the listed versions go from the 0.2 series straight to 1.0.0.